**Claude Tag credentials that are edited in claude.ai**

Some credentials of a Claude Tag Bundle are modified in claude.ai instead of with the Claude API's beta Update Bundle Credential request. A true-or-false flag on the credential object identifies them: when it is true, claude.ai is the place to make the change. The credential renamed "Internal billing API" in the endpoint's sample response has the flag set to `false`. The flag's name is `read_only`.